A moving-company estimate tool has a handler with two branches after it checks the company's encryption key: page someone if the check fails, close the ticket if it passes. Both branches are too coarse.

After an `external_key.failed` or `external_key.recovered` event from organization webhooks (Claude API, beta), the handler calls `POST /v1/organizations/external_keys/{external_key_id}/validate` for the customer-managed encryption key (CMEK). The response's `status` leads to three paths:

| `status` | `error` message | Next step |
| --- | --- | --- |
| `failure` | Says to try again | Follow it, then validate again |
| `failure` | Anything else | Troubleshoot CMEK to find the fix |
| `success` | Not applicable | Check each workspace that uses the key |

The ticket can't close on `success` because validation tests one workspace at most. The company's key management service might still refuse the others.